Some log lines look alarming during an incident even though they caused nothing. Anthropic's workshop sample "Ship Your First Managed Agent" writes such lines down in advance as seed content for its SRE agent, the agent that the workshop brings online in an on-call dashboard for a fictional e-commerce stack. The list of these harmless entries is sample material for that invented system, and it lives in the anthropics/cwc-workshops repository on GitHub at `ship-your-first-managed-agent/memory-seed/known-noise.md`.